Price move attribution shows up twice in the tool list of a crypto plugin for Claude, once for BTC (bitcoin) as `btc_price_move_attribution` and once for altcoins as `altcoin_price_move_attribution`. Deep analysis shows up three times, in `majors_deep_analysis`, `altcoin_deep_analysis` and `btc_deep_analysis`. The list also contains `perp_contract_analysis` and `daily_market_overview`. All of these tools come with the CoinMarketCap plugin in the Claude marketplace.